Seven platform options carry the same stable status for how Claude's thinking is kept in context and cached: Microsoft Foundry, Claude Models on Google Cloud (Google managed), Claude Models on Google Cloud (Anthropic managed), Claude Platform on AWS, Amazon Bedrock (bedrock-runtime), Amazon Bedrock and the Claude API. Covered Models are subject to restrictions on zero data retention (ZDR), for which the feature is otherwise eligible. The feature in question is thinking context and caching.